**`"anthropic/alwaysLoad": true` in Claude Code**

Setting `"anthropic/alwaysLoad": true` in an MCP tool's `_meta` object makes Claude Code load that tool upfront instead of deferring it behind tool search, the feature that loads tool definitions on demand. The value doesn't make startup wait for the server. It also isn't binding on users: the person who configures the server can still defer all of its tools, marked ones included.

```json
"_meta": {
  "anthropic/alwaysLoad": true
}
```